The quality checklist of the initiating-coverage skill, in the equity-research plugin of Anthropic's anthropics/financial-services repository, opens with six critical minimums under the heading "CRITICAL DO NOT DELIVER IF". Four are marked "INCOMPLETE": a DOCX report with fewer than 30 pages, fewer than 25 embedded charts, fewer than 12 comprehensive tables, or fewer than 10,000 words. Having no XLS financial model is a "MISSING DELIVERABLE". Charts that are text descriptions instead of actual PNG/JPG files are a "MAJOR FAILURE".